# Troubleshooting: a built-in Claude Code tool is missing from my session

Some Claude Code tools exist only when a particular mode or setting is active. Check the condition for the tool before treating its absence as a fault.

**`REPL` is unavailable.** This tool runs the JavaScript that Claude writes in Code Mode. It is available only while Code Mode is on.

**`WaitForMcpServers` doesn't appear.** The tool waits for one or more MCP servers that are still connecting in the background, which lets a request use their tools without a session restart. It shows up only when tool search is disabled. With tool search enabled, `ToolSearch` does the waiting. `ToolSearch` is also the tool that searches for deferred tools and loads them when tool search is enabled.

**A subagent has no `SubagentHandback`.** A subagent is a helper agent with its own context window. `SubagentHandback` delivers its final report to whichever conversation receives that subagent's result, and the classifier reviews the report first. Check three things:

1. Claude Code provides the tool only in auto mode.
2. It requires Claude Code v2.1.271 or later.
3. It goes to most subagents other than forks, so a fork doesn't get it.

**`TodoWrite` is disabled.** That is the default. The tool manages the session task checklist, and Claude Code turns it off in favor of `TaskCreate`, `TaskGet`, `TaskList`, and `TaskUpdate`. In sessions that have the task-tracking tools, this setting re-enables it:

```
CLAUDE_CODE_ENABLE_TASKS=0
```